To see input tokens split three ways (uncached, used for cache creation, read from the cache) next to output tokens, request counts and web searches, a Claude Enterprise organization can read the rows of its legacy token usage report. The input figures appear as `uncached_input_tokens`, `cache_creation` and `cache_read_input_tokens`. Generated tokens appear as `output_tokens`, the request count as `requests`, and web search requests as `web_search_requests` nested under `server_tool_use`. The endpoint is the Claude API's `GET /v1/organizations/analytics/usage_report`, reached with a `read:analytics` key; new integrations use `GET /v1/organizations/analytics/usage`.